**When a search term and the returned status differ**

Searching an ERP by a status name does not guarantee that the name comes back. A Claude for Manufacturing skill that looks up purchase orders with `Put-away` may receive `"75"` in the result, a number in place of the word it searched for. The plugin's shared ERP connector file handles this by having skills base status decisions on the code. The behavior it describes belongs to Infor M3, whose status codes are returned as numbers or names.